`CodeExecutionTool20260521` and `CodeExecutionTool20260120` are two code execution tool classes in the Anthropic Java SDK, and each is paired with a different Claude API feature. The class ending in `20260521` goes with Agent Skills, where it appears next to `ContainerParams` and `SkillParams`. The class ending in `20260120` goes with programmatic tool calling. Both features are non-beta and are called through `client.messages()`.